**Q: My support agent in the agent-sdk-workshop customer-support breakout writes nice replies, but I'm nervous it will say something wrong about a customer's account. Is there a component I can add as a check?**

Try adding the `verifier` sub-agent, which is one of the suggested component experiments in that breakout of Anthropic's agent-sdk-workshop. A sub-agent is a helper agent that handles one part of the job for the main agent. The `verifier` works before a reply is sent: it confirms that the facts in the reply match the customer's actual plan and history. The breakout's mock customer records contain plan tiers and history, so there is concrete data to check against. Run the same ticket with and without the `verifier` and compare the replies.